"Claude Code for Data Engineering", an on-demand Anthropic webinar, describes three fire drills that it says data engineers know well. In the first, a pipeline breaks, but no one knows why or what is impacted downstream. In the second, a user reports data staleness, and tracking down the upstream failure takes hours. In the third, a KPI (key performance indicator) value changes, and the reason is buried under 3 simultaneous PRs (pull requests).